How many separate pools of persistent memory can one Claude Managed Agents session draw on? The answer is at most 8. A design that would attach nine or more to a single session exceeds the maximum and needs to be trimmed or reorganized before the session is created. The pools in question are memory stores (public beta), which hold text documents that remain available to later sessions and are listed in `resources[]`.